Twenty rows at a time is too slow for Achieng Cooper, whose logistics dashboard scrolls through months of changes in a routing agent's memory store. She would like each request to bring back more.

On the Claude API's beta List Memory Versions endpoint, the `limit` query parameter sets the maximum number of versions per page. It accepts 1 to 100 and defaults to 20.

```bash
curl "https://api.anthropic.com/v1/memory_stores/$MEMORY_STORE_ID/memory_versions?limit=100" \
    -H 'anthropic-version: 2026-10-21' \
    -H 'anthropic-beta: agent-memory-2026-07-22' \
    -H "Authorization: Bearer $ANTHROPIC_API_KEY"
```

One exception applies. With `view=full`, the setting that includes each version's text, a page holds at most 20 versions. Since Achieng's dashboard shows only paths, times and authors, she leaves `view` at its list default, `basic`, and pages of up to 100 are available to her.